**New resource or import? Deciding per Slack channel**

*Terse:* Twenty Slack channels to put under Terraform for Claude Tag. How do I sort "create" from "import"?

*Answer:* Look each one up with the Claude Tag API (beta, Claude Enterprise organizations only) and sort by the result.

- **Not returned:** write a fresh `anthropic_beta_claude_tag_slack_channel` resource. It sets the channel up in Claude Tag and manages its settings.
- **Returned:** the channel is set up already. Import it, or put every setting you want to retain into the resource's `settings`.

Don't skip the lookup. On a channel that's already set up, the first apply permanently clears stored settings that `settings` omits, and Claude can be turned on or off as a result.